**One workspace, four callers**

Suppose a team reaches a single workspace on Claude Models on Google Cloud (Anthropic managed) from a Java service, a Rust job, a plain HTTP script and the `ant` CLI. All four talk to the Anthropic-operated Claude API through Google Cloud, but each learns its destination differently.

**The Java service** uses the beta SDK client. To pin values in code, overriding the environment, its backend builder starts like this:

```java
GoogleCloudBackend.builder().fromEnv()
    .project("my-project")
    .workspaceId("wrkspc_...")
```

**The Rust job**, also on a beta client, does the equivalent by calling `.project()` and `.workspace_id()` on `google_cloud::ClientBuilder::from_env()`.

**The HTTP script** has no client to build a URL, so its author takes the URL from the platform's docs page. The workspace ID goes inside that URL. The script sends `Authorization: Bearer <Google access token>`; it sends no `x-api-key` header and no `anthropic-workspace-id` header.

**The `ant` CLI** reads the project and workspace ID from the platform's variables or from `--google-cloud-project` and `--google-cloud-workspace-id`. Redirecting it with `--base-url` or `ANTHROPIC_BASE_URL` achieves nothing, since neither is used on this platform. The override that works is `--google-cloud-base-url` or `ANTHROPIC_GOOGLE_CLOUD_BASE_URL`, and it deserves care: the address given there receives the Google token, so a forgotten value should be unset. The same variable also excuses an SDK client from having a workspace ID.

A fifth caller can't be added in one form. `ant beta:worker` isn't supported on this platform, where self-hosted workers for Managed Agents are written by the team.